`client.messages.stream()` in the Anthropic Python SDK opens a streaming Messages API request as a context manager, and it accepts the web search tool through `tools`. Iterating over `stream.text_stream` yields the response text piece by piece. This example asks Claude Opus 5.6 (`claude-opus-5-6`) about the weather in New York City:

```python
client = anthropic.Anthropic()

with client.messages.stream(
    model="claude-opus-5-6",
    max_tokens=1024,
    tools=[{"type": "web_search_20250305", "name": "web_search", "max_uses": 5}],
    messages=[
        {"role": "user", "content": "What is the weather like in New York City today?"}
    ],
) as stream:
    for text in stream.text_stream:
        print(text, end="", flush=True)
```